A fleet-telematics vendor shares one runbook among teams writing Python, PHP and Go. The runbook says "inspect `input_transformations`", and the Go developer can't find a field spelled that way.

The Claude SDKs spell the thinking-binding fields differently by language. These fields concern models with preserved thinking, such as Claude Fable 5.1, which check resent thinking blocks against the conversation that produced them.

| Python | Java, PHP | C#, Go |
| --- | --- | --- |
| `block_binding` | `blockBinding` | `BlockBinding` |
| `prefix_mismatch_behavior` | `prefixMismatchBehavior` | `PrefixMismatchBehavior` |
| `input_transformations` | `inputTransformations` | `InputTransformations` |

The first sits inside the `thinking` config and holds the second, which takes `"error"` or `"drop_block"`. The third is the response array that lists dropped blocks. So the Go developer reads `InputTransformations`, and the PHP team reads `inputTransformations`. The mismatch setting needs the `thinking-binding-controls-2026-08-01` beta header, in addition to `compact-2026-09-04` when compacting.